**`distributed-meeting-fallback-architecture.md` (Zoom plugin reference)**

`skills/general/references/distributed-meeting-fallback-architecture.md` is a reference file in the partner-built Zoom plugin, which lives under `partner-built/zoom-plugin` in the GitHub repository anthropics/knowledge-work-plugins. Its title is "Distributed Meeting Creation and Event Processing with Fallbacks". The file opens with the instruction "Use this architecture for high-volume meeting creation with resilient event processing." The Zoom plugin itself is a Claude plugin for planning, building and debugging Zoom integrations, and this file is one of the references kept under its `general` skill.